**My MCP server isn't in any directory; people just paste its URL into Claude. Who decides whether the website in my app's iframe loads?**

The user does, provided the feature is available to them. A connector that a user adds by URL, and whose address matches no Connectors Directory listing, is a custom connector. Where embedded sites are available for custom connectors, Claude lists the origins you declared for the MCP App's view and asks the user to allow them. A site loads only after the user allows its origin in a conversation.

Availability is limited: embedded sites for custom connectors reach a limited set of organizations, and not every conversation. Elsewhere Claude blocks the origins whatever the user allows, so keep a fallback in the view.